If a request was retried three times with exponential backoff, the thirty seconds of sleeping describes the test rig that day and not the model, so it counts as wall-clock overhead and stays out of the model-latency column. That example comes from Anthropic's eval-audit-and-sweep skill, whose audit checklist starts the clock at the sending of the final, successful request and stops it at the first token for time-to-first-token (TTFT) or the last token for time-to-last-token (TTLT). Besides retries and backoff, the check leaves out local queue or semaphore waits, amortisable connection setup and post-stream processing. It is titled "TTFT and TTLT measured against the right boundaries."